**Q: We resell Claude to our own customers and just finished onboarding one onto Enterprise Frontier Safeguards. Once Anthropic approves them, that's permanent, right?**

No. An approval for Enterprise Frontier Safeguards (EFS) can be taken back. If Anthropic withdraws it, Anthropic can then refuse that customer's requests in any workspace where EFS is turned on.

For a platform serving customers through EFS, onboarding is therefore the start of an ongoing check. Keep looking at each customer's approval status at regular intervals after you onboard them. You could wait until their requests begin to fail and investigate then, but a routine status check tells you about a withdrawn approval earlier than those failures would.